**Reading and maintaining plugin settings files from bash**

A developer whose Claude Code plugin keeps configuration in a `.local.md` file faces several practical jobs: parsing the file from a bash script, updating it atomically, validating it, and handling gitignore and the file's lifecycle. Some hooks should also be active only temporarily, which is done with flag files and quick-exit. Guidance on all of these, with sed, awk and grep patterns for parsing and real-world examples drawn from the ralph-loop and multi-agent-swarm plugins, is in plugin-settings, a skill of Anthropic's plugin-dev toolkit.